**Q: I have a session on claude.ai that I'd like to pick up in VS Code with Claude Code. Possible? Also, my session list is huge and I only remember the branch I was on.**

Claude Code 2.1.33 (February 6, 2026) addressed both needs in VS Code. It added support for remote sessions, which allowed OAuth users to browse and resume sessions from claude.ai. Note the condition: the feature was described for OAuth users. The same release added the git branch and the message count to the VS Code session picker, along with support for searching by branch name. Typing the branch you remember into the picker's search is the way to narrow your list.